**Which capability does a Claude Code channel need for each job?**

Three jobs in a Claude Code channel, the MCP server type that sends outside events into a session, each map to one declaration in the `Server` constructor from the TypeScript package `@modelcontextprotocol/sdk`. To get Claude Code listening for your notifications, declare `claude/channel`. To receive tool approval prompts so that someone can answer them remotely, add `claude/channel/permission`. To have Claude find the reply tool that it uses to send messages back, declare `tools`. The feature is a research preview that Team and Enterprise organizations have to turn on first.

```ts
capabilities: {
  experimental: {
    'claude/channel': {},             // notification listener
    'claude/channel/permission': {},  // permission relay
  },
  tools: {},                          // reply tool discovery
},
```